**How do I tell the hill-climbing report that a smaller verbosity score is the good direction?**

Declare the metric in the `metrics` list of `_state.json`, the state and report config file used when iterating a Claude app against an eval, and add `"better": "lower"`. Each entry has an `id` and a `kind`, such as `binary`, `judge` or `float`. A `label` is optional.

```json
"metrics": [
  {"id": "pass",      "kind": "binary", "label": "Pass"},
  {"id": "quality",   "kind": "judge"},
  {"id": "verbosity", "kind": "float",  "better": "lower"}
]
```

You can leave `metrics` out entirely. In that case the metrics are inferred from the union of the grade keys in `results.jsonl`, the per-case results file. An explicit list overrides that inference.